**Attaching a Claude Tag bundle to a Slack workspace**

The **Where it applies** section of a Claude Tag bundle's page controls the places that receive the bundle's access. As long as the bundle is off for **Slack**, the scope covering all connected workspaces, this section lists every paired workspace with a switch. Turning on a workspace's switch and selecting **Save changes** attaches the bundle there. A second route starts on the **Channels** tab: open the workspace's page and use **Add > Bundle** under **Claude's access**. An unpaired workspace has to be paired with Claude Tag before it can be added.